**Score versus cost per task: the plot behind a Claude API cutover**

A Pareto frontier keeps only the configurations that no alternative beats on quality and price together. In Claude API cost optimization it comes from a simple chart: each tested configuration becomes one point, with eval score on one axis and cost per task on the other. The production cutover decision, meaning the choice of which configuration takes over live traffic, is read from the points on that frontier. The cost axis is per task because API spend is optimized per completed task, not per token.